**A colleague concluded from the Console UI that memory stores are cloud-only for scheduled Claude agents. Is she right?**

She isn't, though the UI explains the impression. In Claude Managed Agents (beta), a scheduled deployment that targets a self-hosted environment can attach memory stores. The deployment form in the Claude Console just doesn't currently offer them for self-hosted environments, so you attach them through the API or an SDK instead.

The real cloud-only restriction covers two other resource types. Both `file` and `github_repository` resources require a cloud environment, which means a self-hosted deployment cannot use either one.